Marisol handles IT for a twelve-person architecture studio. A colleague wants to link the studio's cloud storage to an AI assistant, and she first wants to see precisely which actions it would gain, including any whose names point to changing files.

The Google Drive listing in the Claude marketplace (claude.com/marketplace/plugins/google-drive) shows the tools, meaning the named operations, that come with connecting Google Drive to Claude. There are eleven:

- `copy_file`
- `create_file`
- `download_file_content`
- `get_file_metadata`
- `get_file_permissions`
- `list_recent_files`
- `read_file_content`
- `search_files`
- `share_file`
- `trash_file`
- `update_file`

The set goes beyond searching and reading: alongside `search_files` and `read_file_content` are `share_file`, `trash_file` and `update_file`. Marisol reviews all eleven names with her colleague before anyone selects "Add to Claude."